`claude-haiku-4-5` (Claude Haiku 4.5) has a context window of 200k tokens on Microsoft Foundry. Just one other model there has the same limit: `claude-opus-4-5` (Claude Opus 4.5), which is deprecated. Every remaining Claude model available on Foundry, including Claude Haiku 5.5, Claude Sonnet 4.6 and Claude Opus 5.6, has a 1M-token context window.